**Reading incoming chat and commands**

Chat messages and custom commands from other participants reach an app on the Zoom Video SDK for Linux through callbacks that it implements in its delegate. This differs from raw video and share, which need a subscription on a user pipe. For chat, such as a message sent with the call below, the receiving callback is `onChatNewMessageNotify()`. For commands sent over the command channel, the receiving callback is `onCommandReceived()`.

```cpp
chat->sendChatToAll("Hello everyone!");
```